When Claude Code exits at startup for all developers signing in with claude.ai accounts right after a managed settings rollout, a wrong organization ID can be the cause. The key involved is `forceLoginOrgUUID`, whose job is to stop Claude Code at launch if the claude.ai login comes from a different organization. A value that differs from the real ID therefore locks out the organization's own claude.ai users too. Organizations preparing for the Claude Enterprise HIPAA configuration should have an Owner copy the ID from claude.ai/admin-settings/organization and verify it ahead of deployment.